Priya leads a small product team that ships unfinished features behind on-off switches, runs a couple of AI agents, and measures how releases perform. She uses Claude every day and wants to know whether the Claude plugin marketplace has anything that ties those three jobs to the service her team already uses, LaunchDarkly.

It does. The LaunchDarkly plugin is listed in the Claude plugin marketplace, and its listing describes it as "LaunchDarkly agent skills and MCP servers for feature flag management, AgentControl, and metrics". Feature flags are the switches that Priya's team wraps around new code. AgentControl is the set of skills for agent configs, their model and prompt variations, tools and targeting. The metrics skills help choose and create a metric for an experiment or rollout. Priya adds it with the "Add to Claude" button on the listing, then signs in to LaunchDarkly when prompted.